Priya is building a debugging proxy that sits between a client and a server speaking the Model Context Protocol (MCP). Her logger has one function for traffic coming in and another for traffic going out, and both accept a loosely typed blob because she could not decide what to call "anything that might pass through."

The MCP schema for protocol version 2026-07-28 already has a name for it: `JSONRPCMessage`. It refers to any valid JSON-RPC object that can be decoded off the wire or encoded to be sent, so it covers both directions.

```ts
type JSONRPCMessage =
  | JSONRPCRequest
  | JSONRPCNotification
  | JSONRPCResponse;
```

Priya types both logger functions with `JSONRPCMessage`. Each item is then one of three things: a request that expects a response, a notification that does not, or a response holding a result or an error.